**Four things to read before PHI goes through a feature**

Before protected health information (PHI) passes through any feature of HIPAA-ready Claude API access, confirm coverage and placement rules. Look the feature up in the feature eligibility table to see whether it is eligible for HIPAA readiness. Read the HIPAA Implementation Guide for coverage and for configuration and compliance requirements in detail. Review the PHI handling guidelines, because some features limit where PHI may be placed; structured outputs, for example, must not have PHI in JSON schema definitions. The document that officially determines which features are covered is the organization's signed Business Associate Agreement (BAA).